`GET /v1/compliance/apps/projects/{project_id}/attachments` lists a project's attachments in the Claude Compliance API and supplies the current ID of each project file. The call matters because a `claude_proj_file_...` ID is replaced every time the file is saved. An ID recorded before the most recent save usually returns 404 even though the file still exists, and the listing provides the ID to use in its place.